How was Claude Fable 5.2 evaluated for safety, and what was decided about its deployment? Both answers are in one place, and that place covers two models. Anthropic reports the evaluations and decisions for Claude Fable 5.2 together with those for Claude Mythos 5.2, which shares its specifications and pricing. The document is the system card for Claude Fable 5.2 and Claude Mythos 5.2.